Claude for iOS and Claude for Android both handle uploads through the "+" button. Tapping it offers three choices: "Camera," "Photos," and "Files." One labeling difference exists on the iOS side, where some versions of Claude for iOS show "Add files" in place of "Files." On Claude for Android the three options are named "Camera," "Photos," and "Files."